**Q: Gamma plugin for Claude: which tools does it have?**

Three tools appear on the Gamma listing in the Claude marketplace:

- `generate`
- `get_themes`
- `get_folders`

All three names are lowercase, and the two that begin with `get` use an underscore. Gamma itself is a plugin for creating presentations, documents, social media posts and websites with AI, directly from Claude. Alongside the tool names, its listing says that Gamma generates designed content from prompts or notes, offers smart layouts, customizable themes and AI visuals, and exports to PDF or PPTX.